# On-call runbook: late result rejected for its `tool_use_id`

**Alert:** the Claude Messages API returns 400 `invalid_request_error` with ``unexpected `tool_use_id` found in `tool_result` blocks``.

**Meaning:** with async tools, a call first answered with `status: "running"` can take further results, called late results. This error says that the rejected result isn't a call's first result and that no async call in `messages` has its `tool_use_id`. The API rejects the request before calling Claude.

**Step 1.** Copy the result's `tool_use_id` and search the failed request's `messages` for a `tool_use` block with that `id`.

**Step 2, match found.** The call got a final result as its first answer, so the rejected block is a second result for a call that was never async. Remove the late result and resend.

**Step 3, no match.** Check three causes:

1. *Wrong ID.* Compare it with your job records and correct it.
2. *The call is in a message thread.* Open the continue request and move the late result ahead of any text in its first message.
3. *The messages holding the call were removed.* Trimming the history does this, and so does dropping the messages before a `compaction` block. Go to step 4.

**Step 4, restore or drop.** Put the missing messages back from your own stored copy, including both the call and its results. When no copy exists, remove every result of that call from the request.

**Follow-up ticket.** After cause 3, ask the team that owns history trimming to keep an async call and its results in `messages` while a late result is still expected.